A freelance developer is building a community app on the Masjidbox API. Each time she needs to check how something works, she leaves her code, opens a browser and hunts through documentation pages, and the switching breaks her concentration.

The Masjidbox plugin for Claude is meant for her as well as for people looking up prayer times. Its listing in the Claude marketplace speaks to developers directly: "Building on the Masjidbox API? Search its docs from your editor." With the plugin, the API's documentation can be searched from the editor where she is already writing code.

The plugin includes a component named Masjidbox Docs, which connects to mcp.masjidbox.com. The listing describes the plugin as read-only and says that no account is needed to use it.